# Search-and-replace plan for a monorepo that lists Claude models

A repository holds C#, Java and Go services plus deployment scripts, and all of them fetch Claude models with an `anthropic-beta` header. For Claude API version `2026-10-21`, those calls must use the beta Models namespace, because the non-beta methods have dropped the option. The namespace is `client.Beta.Models` in C# and Go, `client.beta().models()` in Java, `client.beta.models` in Python, TypeScript and Ruby, and `$client->beta->models` in PHP.

**C# (`Anthropic` 13.0.0).** Search for `Betas =` near `client.Models`. `ModelRetrieveParams` and `ModelListParams` in `Anthropic.Models.Models` have no such property now. Change the directive to `using Anthropic.Models.Beta.Models;`, which provides identically named classes, and call `await client.Beta.Models.List(new ModelListParams { Betas = [beta] })`.

**Java.** Search for `addBeta` near `client.models()`. In `com.anthropic.models.models`, the two params classes lost `betas()` and their builders lost `betas` and `addBeta`. Import `ModelListParams` and `ModelListPage` from `com.anthropic.models.beta.models`, then call `client.beta().models().list(ModelListParams.builder().addBeta(beta).build())`.

**Go.** Search for `Betas:` inside `ModelGetParams` or `ModelListParams` literals, since neither struct has the field anymore. Switching the service alone is not enough, because the params type has a different name:

```go
page, err := client.Beta.Models.List(ctx, anthropic.BetaModelListParams{
	Betas: []anthropic.AnthropicBeta{beta},
})
```

**Scripts (`ant` CLI 2.0.0).** Search for `ant models` lines containing `--beta`, a flag those commands no longer take. Rewrite `ant models list --beta "$BETA"` as:

```bash
ant beta:models list --beta "$BETA"
```

Limit each replacement to the calls that send a beta header.